**Q: Set `--server-auto-mode-lists all` on my Claude Code self-hosted runner. No rules seem applied. Which flag forces it?**

None does. The request to apply auto mode rule lists (`environment`, `soft_deny`, `allow`) comes from Anthropic's control plane, and no runner setting can trigger it. When the control plane doesn't ask, sessions get no list at all, whichever value you chose.

To find out which case you're in, start the runner with `--log-level debug`. For every session it then logs a line containing one of these strings:

```
the server asked this runner to apply
the server did not ask this runner to apply the auto mode lists it sends
```

The second string means your `all` setting had nothing to apply for that session. Self-hosted environments are in public beta on Team and Enterprise plans.